**Browser actions from a conversation with Claude**

Taking a screenshot, clicking a button, filling in a form, moving between pages and extracting data are common steps in web work. A Claude Code user can trigger each of them without leaving the conversation with Claude, by asking in plain language. The plugin that makes these five actions available in Claude Code is Stagehand, listed in the Claude marketplace.